Misspelled surnames are common on a genealogy site, and many lookups in its parish records find no match. The records tool throws an exception in that case, so the family historian sees a generic failure screen.

The tool normally hands Claude `search_result` blocks, the Messages API content type for citable passages with a source and title. When a search fails or comes back empty, the recommended response is a plain text block that describes the outcome, not a raised error:

```json
{
  "type": "tool_result",
  "tool_use_id": "toolu_01A09q90qw90lq917835lq9",
  "content": [{ "type": "text", "text": "No results found." }]
}
```

Given this result, Claude (for example `claude-opus-5-6`, though search results work on every model) explains the empty search to the user, and the conversation continues. The text block is valid here because the tool result holds no search results. Placing it beside a `search_result` in the same tool result would return a validation error.